Her new connection is working, and the owner of a cleaning company asks whether she can now forget about it. The build-connector skill in Anthropic's Small Business plugin tells Claude not to oversell reliability at this moment. A custom connector is not a first-party integration, and an owner who believes it is one will not investigate when data quietly goes stale. A bare "All set — ServiceTrade is connected." is the skill's example of a bad reply. The better reply explains how the connection can break:

```
Connected. Worth knowing how this breaks:
  - The token expires in 90 days. I'll flag it before then.
  - If they change their API, this stops working. No warning from their side.
  - If work orders ever show as zero and that seems wrong, it's probably this,
    not your data.
```